Managing environments on Claude Platform on AWS requires an AWS IAM permission that matches the request being sent. A new environment is made with `POST /v1/environments`, which needs `aws-external-anthropic:CreateEnvironment`. Enumerating environments with `GET /v1/environments` needs `aws-external-anthropic:ListEnvironments`. A change sent as `POST /v1/environments/{id}` is covered by `aws-external-anthropic:UpdateEnvironment`. Archiving through `POST /v1/environments/{id}/archive` falls under `aws-external-anthropic:ArchiveEnvironment`, while removal through `DELETE /v1/environments/{id}` falls under `aws-external-anthropic:DeleteEnvironment`.